**Q: Suppose my session ends while half the workers in a siege round have finished. What happens to the other questions when I come back?**

In `/math-proof:siege`, a skill in the math-proof plugin for Claude Code, a round's batch of worker sub-agents is called a wave, and each question is a query. If the phase recorded in `state.md` is a wave, the resumed run starts by running the `answers` command of the bookkeeping script, `ledger.py`, on that wave's query stems. Workers are then launched only for the queries that the script does not report as answered, so finished answers are kept. This launch counts as the wave's first. The wave's single re-run of still-unanswered queries therefore remains available and follows as usual.